**How to find the detailed documentation for Claude 2, Claude 3, Claude Sonnet 3.7 and Claude 4**

Suppose that you inherit a project whose notes mention lower-numbered Claude versions, and you want Anthropic's documentation of each one. These steps lead to it.

1. Open the Model cards page of the Claude Platform documentation at https://platform.claude.com/docs/en/resources/overview. It gathers the system cards and model cards that document Claude models in detail, starting with Claude 2 and reaching Claude Opus 5.6 and Claude Sonnet 5.6.

2. For Claude 2 models, look for the words "Model Card", because that document is not titled a system card. The Claude 2 Model Card is at https://www.anthropic.com/claude-2-model-card.

3. For Claude 3 models, the same title applies. The Claude 3 Model Card, at https://www.anthropic.com/claude-3-model-card, documents them and also contains the latest 3.5 addendum.

4. For Claude Sonnet 3.7, look for "System Card". The Claude Sonnet 3.7 System Card has performance and safety details for that model. Type its address with care: the title reads "Sonnet 3.7", but the URL places the version first, as in https://www.anthropic.com/claude-3-7-sonnet-system-card.

5. For Claude 4 models, open the Claude 4 System Card at https://www.anthropic.com/claude-4-system-card. Its title has a version number and no family name such as Opus or Sonnet, and it gives detailed documentation of the Claude 4 models.

Of these four documents, the two for Claude 2 and Claude 3 are model cards, and the two for Claude Sonnet 3.7 and Claude 4 are system cards.